After four months of leave, Owen, a school bursar, asks Claude to check his calendar and is told to sign in to Microsoft again. Before his leave he never had to, even on long working days.

Both experiences follow from how the Microsoft 365 connector for Claude manages tokens for work or school accounts. Access tokens typically expire within 60-90 minutes under Microsoft Entra ID defaults and are refreshed automatically, which is why Owen noticed nothing day to day. Refresh tokens expire after 90 days of inactivity by default, and that requires re-authentication. Owen signs in again to restore the connection.

The school's administrator can customize the 90-day period with a token lifetime policy in Microsoft Entra ID. Admins or users can also revoke access at any time through Entra ID. The connector doesn't see or store Owen's password.